Pulling a supplier's contact address out of a message works with a rule that the Claude API applies itself. In structured outputs (Claude responses bound to a JSON schema), a constraint is API-enforced when the Claude PHP SDK includes it in the schema it transmits. Two `#[Constrained]` arguments treated that way are `const` and `format`, and the second one marks a string property as an email address:

```php
class Supplier implements StructuredOutputModel
{
    use StructuredOutputModelTrait;

    #[Constrained(format: 'email')]
    public string $email;
}
```